**Workspaces page side panel: checking an EFS save**

The side panel for a workspace on the Claude Console's **Workspaces** page shows whether a customer-owned bucket was saved correctly under Enterprise Frontier Safeguards (EFS, in beta). The save worked when **Case review by** reads **My organization**. For any other value, open that workspace on the **Data retention** page and click **Save** once more, even if nothing has changed. If you can't save again, or the value still isn't **My organization**, contact your Anthropic account team before you send real traffic.